To see which workspace reservations a particular user holds, a Zoom Rooms API client calls `GET /workspaces/users/{userId}/reservations` (`userListReservations`). Workspaces that were released by timeout are listed with `GET /workspaces/released_workspaces_by_timeout`. Check-in and check-out of a reservation share one endpoint, `POST /workspaces/events`, whose operation ID is `reservationEvent`. All three appear in `rooms.md`, the Rooms endpoint reference of the partner-built Zoom plugin in the anthropics/knowledge-work-plugins repository.